When a subagent in a Claude Managed Agents (beta) multiagent session lacks a detail that its coordinator learned earlier, the explanation is isolation: conversation history and tools are not passed between agents. Two channels carry information across. The coordinator can spell the detail out in the message that delegates the work, or it can save it to a file, since the filesystem is common to every agent in the session. The isolated unit behind this behavior is the thread, and each agent runs in its own.